# Two Engineers Tighten a Session's Spend Cap

Priya had created a Claude Managed Agents session (beta `managed-agents-2026-04-01`) with a $40.00 budget and decided the job deserved less. She asked Tom to look at her cURL call.

**Priya:** Can a cap go down, or only up?

**Tom:** Either direction. The single condition is that the new `max_list_cost` is greater than the list cost this session has already used. How much has it consumed?

**Priya:** About $12.

**Tom:** Then $25 is allowed and $10 is not.

**Priya:** So I send `"amount": 25`?

**Tom:** Two problems. The unit is cents, and the value is an integer inside quotes. Twenty-five dollars is `"2500"`, just as your original forty was `"4000"`.

```bash
curl -X POST https://api.anthropic.com/v1/sessions/$SESSION_ID \
  -H "Content-Type: application/json" \
  -H "x-api-key: $ANTHROPIC_API_KEY" \
  -H "anthropic-version: 2026-10-21" \
  -H "anthropic-beta: managed-agents-2026-04-01" \
  -d '{ "budget": { "type": "limit", "max_list_cost": { "amount": "2500", "currency": "USD" } } }'
```

**Priya:** My first plan was to clear the old budget with `null` and then add the smaller one.

**Tom:** That would leave you with no cap for good. `{"budget": null}` goes to this very same URL, but it removes the limit entirely, and a removed budget can never be put back on that session.

**Priya:** One endpoint, and the body decides what happens.

**Tom:** Yes. A `budget` object with `"type": "limit"` changes the cap, and `null` drops it permanently. If you later find $25 too tight, send a larger `max_list_cost` the same way, and the session keeps its limit while getting more room.